After the setup test succeeds in the Claude Console, or after the Admin API activates the bucket, you can't go back to the Console for the filled-in apply command of your Google Cloud customer-owned storage bucket (Enterprise Frontier Safeguards, beta). Save it before that point. Two things need preserving: the exact `terraform apply` command with your values, and everything in the folder where you ran `customer-bucket-setup-gcs.tf`.